Adding a Gmail address to Outlook does not make it usable with Claude, and the same holds for Yahoo, iCloud, IMAP, and POP accounts. All five are unsupported by the Claude for Outlook add-in, which depends on Exchange Online through Microsoft 365. For Outlook on Windows specifically, Microsoft's stated position is that add-ins are not supported on such accounts.